**A `wag` credential is not checked when it is created**

A `wag` credential is the vault entry for a workload authorization grant (WAG). This beta feature of Claude Managed Agents, available by request, lets an agent call an OAuth-protected MCP server under its own identity. Creating the credential doesn't contact the MCP server, so a successful create request says nothing about whether the server will accept the agent. The validation endpoint for OAuth credentials doesn't support `wag` credentials either. To test the setup, run a session that references the vault and uses the server.